**Q: I do my best thinking on walks, but I figured a spoken chat with Claude vanishes once it ends. Do I need to take notes myself?**

No notes needed. Conversations in voice mode, Claude's spoken back-and-forth, are saved like any other chat, so everything you talked through is there as text when you return. Claude can also draw on memory and your past conversations, which lets you pick up where you left off.

This makes it easy to pair voice mode with dictation, the feature that turns your speech into text in the message box. Think the problem through in voice mode on your walk, and ask Claude to sum up the plan once you've decided. Back at your desk, reopen the chat and dictate the follow-up.